Marta maintains the build tooling at a game studio. Until now Claude could only read the studio's engine repository, and she wants it to be able to write there too. She sends the change through the beta Claude Tag API, and it comes back with HTTP 400 and the error code `repository_read_only`.

The Bundle, the Claude Tag object that grants repository access, already grants read-only access here. The error appears when two things hold together: an entry added to `repositories` would raise that read-only access, and the request leaves `read_only_repositories` out. The details, of type `BetaRepositoryReadOnlyErrorDetails`, tell her which entries are at fault, exactly as she sent them and in the same order:

```json
{
  "error_code": "repository_read_only",
  "repositories": ["<entry as sent>"]
}
```

Because the omission is half of the condition, Marta resends with `read_only_repositories` included alongside `repositories`.